Programmatic access is the recommended way for Anthropic's MCP tunnel Helm chart to authenticate to the Tunnels API on Claude Platform (MCP tunnels are in research preview). The chart's setup component exchanges the cluster's projected ServiceAccount token through a Workload Identity Federation rule. It then fetches the tunnel token, generates a certificate authority (CA) and a server certificate, registers the CA with Anthropic, and stores everything in a Kubernetes Secret. You handle no secrets by hand.